**Trying a new provider on just one machine**

To be cautious, Lucía switched one of her six runner hosts to Amazon Bedrock and planned to keep her test session on that host. The session paused overnight, resumed on another host, and came up without the Bedrock settings.

In Claude Code self-hosted environments (public beta, Team and Enterprise plans), a runner is the process that executes cloud sessions on the organization's infrastructure. Sessions are routed to the environment as a whole, not to a particular runner, and a session that is requeued or resumed can land on a different one.

Every runner in an environment should therefore be configured the same way, including its settings for Amazon Bedrock or Google Cloud's Agent Platform. Lucía applies the same variables to all six hosts and restarts each runner:

```bash
export CLAUDE_CODE_USE_BEDROCK=1
export AWS_REGION=us-east-1
```